**Q: Organic clicks fell last month and my boss wants an explanation plus a general search summary. Which commands in Windsor.ai for Organic Traffic help?**

Two slash commands in the Windsor.ai for Organic Traffic plugin for Claude match those requests. For the explanation, use `/find-traffic-drop`, which finds the pages, queries or channel behind a drop in organic clicks or sessions.

For the summary, use `/seo-report`. It builds an organic search report from Google Search Console covering top queries and pages, movers, branded share, and pages that have high impressions but low CTR (click-through rate).